**Q: I want to parse the HTTP body myself. Can the Anthropic TypeScript SDK hand me the untouched fetch response?**

Yes, through `.asResponse()`. Most methods in the SDK return a promise called an `APIPromise`. Calling `.asResponse()` on it gives you the raw `Response` from `fetch()` as soon as the headers of a successful response arrive. The SDK leaves the body unread, which makes this method a fit for custom parsing or streaming logic.

```typescript
const response = await client.messages
  .create({
    max_tokens: 1024,
    messages: [{ role: "user", content: "Hello, Claude" }],
    model: "claude-opus-5-6"
  })
  .asResponse();
console.log(response.headers.get("X-My-Header"));
console.log(response.statusText);
```

Chain the call onto `create()` before awaiting, as shown, since the method belongs to the promise. If you also want the parsed data, use `.withResponse()` instead.